**`x-api-key` with `ANTHROPIC_AUTH_TOKEN` and a custom base URL**

The `x-api-key` request header changed in Claude Code 2.1.353 (December 18, 2026) for one combination of settings: requests that use `ANTHROPIC_AUTH_TOKEN` together with a custom `ANTHROPIC_BASE_URL`. On those requests, the header came to be set only by `ANTHROPIC_API_KEY`, by `apiKeyHelper`, or by a custom header. The release notes advised users to set one of the three if their proxy answers 401.